To confirm that a per-user setting for the Claude Office add-in was stored, read it back from Microsoft Graph. There is no lag to wait out, because Graph reads reflect the write immediately. The check is useful since a successful write prints nothing, its response being a 204 status and an empty body. The read-back is a GET on the user with `$select` naming the extension attribute:

```bash
az rest --method GET --uri "https://graph.microsoft.com/v1.0/users/<upn>?\$select=extension_c2995f3111e74882b7a7ef9def0a0266_<key>"
```